Mei-Ling is building a code editor that lets people install Model Context Protocol (MCP) servers on their own machines. She has two open questions: what security is expected of a client like hers during installation, and whether MCP's software development kits (SDKs) are sorted into levels.

Each question has a matching Specification Enhancement Proposal (SEP), the kind of document used to propose major changes to MCP. SEP-1024, "MCP Client Security Requirements for Local Server Installation", was created 2025-07-22 and fits the first. SEP-1730, "SDKs Tiering System", was created 2025-10-29 and fits the second. Both are Standards Track proposals with status Final, meaning finalized with the reference implementation complete.

Mei-Ling can read the technical specification and rationale of each on the MCP docs site, at `/seps/1024` and `/seps/1730`.